**The deadline for rescuing files from affected sessions**

Starting sandboxes is the point after which some files are gone in a restored self-hosted Claude Managed Agents deployment. If a session was created after the backup, or if you archived it during the post-restore cleanup, its files disappear once sandboxes are running again. Fit a copy step between archiving those sessions and starting sandboxes, and use it to copy each such session's `/workspace` files.